Claude Managed Agents workflow runs are supported on three platforms: the Claude API, Claude Platform on AWS, and Claude Models on Google Cloud (Anthropic managed). The status on each of the three is beta. A workflow run is one execution of a program that an agent writes to run many agents and combine what they return. The feature's beta header is `managed-agents-2026-04-01`.